`filter[]` is an optional query parameter of the Claude API's beta Get Artifact Activity endpoint (`GET /v1/organizations/analytics/artifacts`) that scopes the results. Each entry is a string shaped as `dimension:value`, such as `filter[]=rbac_group_id:{id}`, and a request may hold at most 100 entries. Entries that repeat one dimension are combined with OR, while entries for different dimensions are combined with AND. The request below covers shared artifacts from `chat` or `cowork`.

```bash
curl -G https://api.anthropic.com/v1/organizations/analytics/artifacts \
    -H "Authorization: Bearer $ANTHROPIC_API_KEY" \
    -d 'date=2026-09-01' \
    -d 'filter[]=product:chat' \
    -d 'filter[]=product:cowork' \
    -d 'filter[]=is_shared:true'
```